Two services are on the whiteboard at an energy utility: a reporting job that only reads claude.ai chats and projects, and a maintenance job that removes obsolete ones. The developer assumes that a key able to read can also remove.

In the Claude Compliance API, for Claude Enterprise organizations, those are separate grants. Retrieval is covered by `read:compliance_user_data`. The four delete endpoints (Delete chat, Delete file, Delete project document and Delete project) all additionally require `delete:compliance_user_data`, which is granted separately from the read scope when the Compliance Access Key is created.

Both scopes exist only on Compliance Access Keys (`sk-ant-api01-...`) created in claude.ai; Admin API keys (`sk-ant-admin01-...`) get 403 Forbidden on these endpoints. The reporting job can run on a read-only key, and the delete scope can be reserved for the maintenance job's key, since every successful delete is permanent.